A new hire installs his favorite Claude Code mod on his company machine. Half of it works and half does nothing, and he starts adding debug prints to find out why.

A mod is a plugin that runs code inside Claude Code. Where the built-in guard loads, as it does on machines with managed settings, it passes over a user's hooks on certain events by default. On Claude Code v2.1.299 or later, `/plugin` says so in the plugin's details and in the **Errors** tab, naming each hook as the mod registered it:

```text
Its hooks on classic.Stop, prompt.section do not run here: where an organization manages Claude Code, these events pass over the plugins you install
Only a plugin that counts as your organization's own runs hooks on these events. An administrator sets that up in managed settings
```

Some skipped cases get no note, such as `tool.describe` on the descriptions of the organization's tools.